Getting any thinking at all from Claude Haiku 4.5 or Claude Opus 4.5 means setting a fixed budget, since neither model offers adaptive thinking. The same holds for Claude Sonnet 4, Claude Opus 4, Claude Opus 4.1, and Claude Sonnet 4.5 wherever a platform continues to serve them. For all six, the one available option on Claude Platform is the deprecated extended thinking type `"enabled"`, configured through `budget_tokens`.